**I added a self entry to my subagents. Where do I configure which sites it can search and fetch?**

There is nothing separate to configure for it. In Claude Managed Agents (beta), the `predefined_agents` list of `subagents` can hold this entry:

```json
{"type": "self"}
```

Such an entry carries no web settings of its own. It follows whatever `web_search` and `web_fetch` settings the session's agent has at present, including the `allowed_domains` or `blocked_domains` lists that control reachable hosts. To change what it can reach, change the session agent's settings. On an existing session, you do that by updating the session's tools while it is idle, and every thread picks up the new lists from its next turn.